Marcus downloads his whole organization's Claude skill usage and deletes rows by hand, because he only cares about one team's activity in Claude Code or Cowork. The `filter[]` query parameter of the Claude API's beta Get Skill Usage endpoint can scope the results before they reach him. Each entry has the form `dimension:value`.

```
GET /v1/organizations/analytics/skills?date=2026-03-10&filter[]=rbac_group_id:{id}&filter[]=product:claude_code&filter[]=product:cowork
```

Entries repeated within one dimension combine as OR, and entries across dimensions combine as AND. This request therefore means: users in that RBAC (role-based access control) group, AND the product is Claude Code OR Cowork. A request can carry at most 100 `filter[]` entries. The endpoint is available on a Claude Enterprise plan and requires an API key with the `read:analytics` scope.